# How to prepare a Linux machine and start the Claude Science desktop app

The Claude Science desktop app has closed, and Claude Science is now in Claude. Access to the standalone app ended on December 16, 2026 (January 8, 2027 for Enterprise). These steps are kept for reference and assume a machine where the Linux version is already installed.

**1. Install the sandbox dependencies.** The app's sandbox relies on bubblewrap 0.8.0 or later and socat. A system-wide install needs root or `sudo`. Pick the line for your distribution:

```bash
# Ubuntu or Debian
sudo apt-get update && sudo apt-get install -y curl bubblewrap socat
# Fedora or RHEL
sudo dnf install -y curl bubblewrap socat
# Arch
sudo pacman -S curl bubblewrap socat
```

Claude Science looks for these programs in system folders such as `/usr/bin` and `/usr/local/bin`, not on your PATH. Without administrator access, ask your system administrator to install them, or approve a copy of your own, such as one from conda.

**2. Check the bubblewrap version.** The package in Ubuntu 24.04's repositories is new enough, while the one in Ubuntu 22.04's is not. On every distribution, confirm 0.8.0 or later before you go on:

```bash
/usr/bin/bwrap --version
```

**3. Start the app.**

```bash
claude-science serve
```

On the first launch a local URL is printed immediately, and the starter Python and R environments continue setting up afterward.

**4. Sign in and finish the setup wizard.** Once you are signed in with your Claude account, a wizard asks which connectors and skills to enable, which websites Claude can access, and whether memory is on. None of these choices is final, because each can be changed in Settings at any time.